Kofi, a data engineer, has gotten his application to fetch the names of the tools that a separate GitHub program offers. Knowing the names is not enough: he needs one of them to run with particular inputs and hand back the output.

In MCP, the CallToolRequest and CallToolResult pair does this. The MCP client, the bridge inside Kofi's server, sends a CallToolRequest telling the MCP server, the program that provides the tools, to run a specific tool with given arguments. The MCP server executes it and replies with a CallToolResult that contains the execution results. In an application built on Claude, the arguments are the ones Claude specified in its tool use request. This pair is different from ListToolsRequest and ListToolsResult, which only report which tools are available.